A Claude Code cloud session starts on a submitted task in a fixed order: Claude clones the selected repositories, runs your setup script if one is configured, and begins working. Every task receives a session and a branch of its own. Because of that separation, you can submit another task without waiting for the current one to finish.